**The `open_telemetry` dictionary in the Anthropic Python SDK**

`Anthropic(open_telemetry={...})` accepts a dictionary of OpenTelemetry settings in the Anthropic Python SDK. In the code below, `tracer_provider` names the provider that gets the SDK's spans, and `content_mode`, nested under `traces` and set to `content`, records prompts and responses in them. Passing the dictionary overrides every `ANTHROPIC_OPEN_TELEMETRY*` environment variable, and keys that it leaves out use their defaults.

```python
from anthropic import Anthropic
from opentelemetry.sdk.trace import TracerProvider
from opentelemetry.sdk.trace.export import ConsoleSpanExporter, SimpleSpanProcessor

provider = TracerProvider()
provider.add_span_processor(SimpleSpanProcessor(ConsoleSpanExporter()))

client = Anthropic(
    open_telemetry={"tracer_provider": provider, "traces": {"content_mode": "content"}}
)
```